Worried that notes would vanish with each throwaway container, the developer of a screenwriting assistant drafted host volume mounts plus a nightly cleanup job. The assistant uses Claude Managed Agents (beta) in a self-hosted environment, with one sandbox per session and a memory store, a set of files that Anthropic holds and the SDK's `EnvironmentWorker` downloads under `/mnt/memory/`.

Both workarounds can go. The memory directories need no bind mount to the host, since the worker uploads before the sandbox exits, and discarding the sandbox leaves nothing to clean up. The image does need a writable `/mnt/memory`. The per-store directories inside it are created by the worker, which refuses the work item if something already exists at that path.

One operational rule protects the notes: to stop a container early, send a signal such as SIGTERM that the entrypoint converts into cancellation. A kill prevents the upload from running.